Deterministic tool serialization means that the `tools` list of a Claude API request comes out in the same order every time. The recommended method is sorting by name. Tools are the first thing rendered in the prompt, and prompt caching depends on identical leading bytes, so a stable order keeps cache hits stable from one request to the next. In Python:

```python
tools = sorted(tools, key=lambda tool: tool["name"])
```